**@BotFather and `/newbot` for the Claude Code Telegram plugin**

@BotFather is the Telegram account that creates the bot used by Anthropic's Telegram plugin for Claude Code. The user opens a chat with it and sends `/newbot`. BotFather then asks for a name, which is the display name shown in chat headers and can be anything, spaces included, and for a username, a unique handle ending in `bot`. A username such as `my_assistant_bot` gives the link `t.me/my_assistant_bot`. BotFather replies with a token resembling `123456789:AAHfiqksKZ8...`, which must be copied whole, leading number and colon included.